**How to Plan a Claude Cowork Rollout Before Opening an Admin Console**

Claude Cowork lets employees delegate complex, multi-step tasks to Claude. An enterprise deployment starts with planning, and the planning and prerequisite steps should be finished before anyone touches an admin console. The security review can proceed in parallel with the other steps.

**1. Name the people the rollout depends on.** Later steps stall when these people are brought in late.

- The Primary Owner is one person per organization, so confirm who holds the role.
- A DNS admin and an identity provider (IdP) admin are needed. This is already done for organizations on Claude Enterprise.
- Each data source, such as M365, Slack, or Google Workspace, needs one connector owner.
- A mobile device management (MDM) admin is needed if the deployment is central.

**2. Decide how the Claude Desktop app reaches users.** The two options are pushing it through MDM and having users install it themselves. Plan communications as well, so that users know to install the app before launch day.

**3. Pick an org architecture.** There are three choices: a single org with role-based access controls (RBAC) and groups, a parent-child structure, or multiple parents. Base the choice on the number of identity providers in use and the amount of data isolation needed. Give this decision careful attention, since every subsequent setup step is shaped by it and changing it later is challenging.